Zoho Projects is a plugin in the Claude marketplace on claude.com, listed under the description "Zoho Projects MCP for Task & Project Automation". Once added to Claude, it lets Claude control Zoho Projects data and task operations. It does this through MCP (Model Context Protocol) tools, which are named operations that Claude can call, such as `getAllProjects`, `createTask` and `updatePhase`. The listing states its function in one line: "Control Zoho Projects data and task operations through MCP tools."